Moody's said that its GenAI-ready data offerings enrich its data via a semantic layer and deliver it through Model Context Protocol (MCP) servers and Smart APIs. According to Moody's, its partnership with Anthropic makes its data estate accessible "directly where our customers are innovating." That estate includes ratings, research, and public and private company information.